Choosing `unrestricted` as the networking mode of a Claude Managed Agents environment suits jobs whose sites can't be listed in advance, which `limited` mode requires through `allowed_hosts`. The cost is scope: full egress goes to the whole sandbox, not only to `web_search` and `web_fetch`. Secrets and sensitive files should therefore stay out of that sandbox. When configuring an environment for someone else, offer `unrestricted` with this warning and leave the decision to them.